After Anthropic's approval came through, a library-catalog software firm unpacked the Terraform module it was sent and now needs the file that calls it.

For Enterprise Frontier Safeguards (EFS) on Claude models on Google Cloud (Google managed), in beta (Preview), save `main.tf` next to the `module` folder. Set `project_id` to the project holding the buckets and `anthropic_org_id` to the ID in the Claude Console's organization settings. Add one bucket per region used; a bucket's globally unique name and its location can't change later.

```hcl
module "anthropic_cms" {
  source           = "./module/cms-setup"
  project_id       = "BUCKET_PROJECT_ID"
  anthropic_org_id = "YOUR_ANTHROPIC_ORGANIZATION_ID"
  contents         = "records_transcripts_cases"

  buckets = {
    us = {
      name           = "YOUR_BUCKET_US"
      location       = "us-west3"
      endpoint_group = "us"
    }
  }
}

output "anthropic_enrollment" { value = module.anthropic_cms.enrollment }
```

These commands create the buckets:

```bash
gcloud auth application-default login
terraform init
terraform plan -out=efs.plan
terraform apply efs.plan
```